Charges can continue after a person's access to the standalone Claude Science app has ended, because jobs on Modal go on running and billing regardless of the app's closure. Paying for the run doesn't guarantee the output survives, either. The results of those jobs can be lost, with one exception: results that Claude wrote to a Modal Volume.